Five kinds of task call for the same skill in the Data Analyst plugin from Anthropic's knowledge-work-plugins repository: looking at how values are distributed, checking whether a result is significant, finding anomalies, working out correlations, and making sense of statistical results. A question about whether two metrics are correlated falls on that list, and so does a request to interpret a test's output. All five are named as use cases in the description field of the statistical-analysis skill.